A two-person team testing a desktop photo editor has written its own plumbing: ask Claude what to click, perform the click, send back a screenshot, repeat, and pause for a human before anything gets deleted. The loop is brittle, and they are tired of maintaining it.

Anthropic's Python and TypeScript SDKs cover this work with a computer toolset class, in beta, for `computer_toolset_20260801`, the toolset version of the computer use tool that gives Claude screenshot, mouse and keyboard control of a desktop. The team can begin with a driver from a partner, or write their own driver in Python or TypeScript. Either way, the SDK takes over the loop, and it also runs the approval callback that the developers pass in. Their human check belongs in that callback, and the hand-written loop is no longer needed.